A fraud investigator at a regional health plan wants to screen last quarter's claims, but nothing has been loaded yet. All she has is a folder of raw exports, and she wonders whether the tool can work with them.

The fraud-detection skill in the healthcare plugin of the GitHub repository anthropics/healthcare covers this case with a guide called LOAD-CLAIMS.md. The guide maps a payer's raw claims into the skill's canonical schema, the fixed set of tables that the skill's detectors read. It is followed in two cases: when step 1 of the skill's `SKILL.md` finds no claims database yet, or when the user points at a raw source. Both apply to the investigator. She has no database, and pointing Claude at her export folder is also enough to start the LOAD-CLAIMS procedure.